With `GetEnvironment`, an AWS IAM action in the `aws-external-anthropic` namespace, a principal on Claude Platform on AWS gets four read routes for a Claude Managed Agents environment:

| What is read | Route |
| --- | --- |
| The environment | `GET /v1/environments/{id}` |
| Its work | `GET /v1/environments/{id}/work` |
| One work item | `GET /v1/environments/{id}/work/{work_id}` |
| Work statistics | `GET /v1/environments/{id}/work/stats` |

Polling for work falls outside this action. The route `GET /v1/environments/{id}/work/poll` maps to `ProcessEnvironmentWork` instead.